Priyanka manages a privacy program but holds no law license. She expects that admitting this during setup will either hide half the tool or bury every answer under the same warning.

The `cold-start-interview` skill in the privacy-legal plugin, part of Anthropic's claude-for-legal GitHub repository, calls for neither. It tells Claude to give non-lawyer users, with or without attorney access, a notice once rather than on every output. The notice says they can use every feature: triage, DPA (data processing agreement) review, PIAs (privacy impact assessments), DSAR (data subject access request) responses, reg-gap analysis and policy monitoring.

What changes is the framing. Outputs are presented as research for attorney review, not as verdicts. Instead of "cleared to sign," Priyanka gets "here's what I found and here are the questions to ask before you sign," which the skill calls more useful than a green light she can't be sure of.